Tomás is the only systems administrator at a small publishing house. He has a token for a catalog service, one Linux VM, and a request from the developers to make the token work in their Claude Code sessions while it stays on that VM. He wants the order of work before he starts.

With the self-hosted Agent Proxy, he uses a secret reference, which keeps the value on the proxy's side. There are three parts. He stores the credential's value on the proxy's side, adds an entry for it to the proxy's secrets file, and then enters that entry's id on claude.ai in place of the value.

On a VM, he writes each `file:` value on the proxy's machine, in his own terminal. If he would rather not keep a file there, the value can sit in a cloud secret manager that the proxy reads.